**Test Plan: Expiry Handling in a Java Wrapper Around the Claude Files API**

*Scope.* The wrapper uploads files with the Claude Java SDK (2.56.0 or later) and optionally sets `expiresInSeconds`, the number of seconds after upload at which a file expires. All cases call `client.files()` without a beta header.

| Case | Input | Expected result |
|---|---|---|
| Lower bound | 3,600 | Allowed; the file expires 1 hour after upload |
| Upper bound | 7,776,000 | Allowed; the file expires 90 days after upload |
| Too short | 3,599 | Outside the permitted range; our wrapper refuses it |
| Too long | 7,776,001 | Outside the permitted range; our wrapper refuses it |
| Not set | none | Valid upload; `expiresAt()` is an empty `Optional` |
| Use after expiry | ID of an expired file | The message that references it fails |

*Fixture for the lower bound:*

```java
FileMetadata shortLived = client.files().upload(
    FileUploadParams.builder()
        .file(Paths.get("/path/to/doc.pdf"))
        .expiresInSeconds(3600L)
        .build());

DocumentBlockParam doc = DocumentBlockParam.builder()
    .fileSource(shortLived.id())
    .build();
```

The same fixture serves the last row: wait out the hour, then send a message containing `doc`, the document block that attaches the PDF.

*Notes for test authors.* Inputs are whole numbers of seconds. Keep the header `files-api-2025-04-14` out of the suite, since requests carrying it receive the expiry value only when one was set, and the wrapper is specified against the headerless behavior.

*Out of scope.* No case asserts that the file's data has been erased at expiry. An expiry in the Claude Files API offers no guarantee of deletion, so such an assertion would test a promise that the feature does not make.